**Checking that a young reader can decode a pattern**

Three to four words with the target pattern, read aloud to the teacher, make up the closing check of a K–2 phonics lesson. One contrast word is mixed in, for example a short-a word among a_e words. Dictation is oral, so those words stay off the child's exit ticket. Practice lists use nothing beyond the pattern and previously taught graphemes, and they appear in large print for pointing and reading (a `display: "large"` table in the Word path) instead of paragraph runs. These rules govern Phonics/Decoding lessons in `k12-lesson-plan-creation`, a Claude for Teachers skill.